**Recipe: preparing a project environment with the Claude bash tool**

Installing packages and configuring an environment is one of four kinds of work suited to the Claude API bash tool (`bash_20250124`). The others are development workflows such as builds and tests, system automation with scripts and file management, and processing of files and datasets.

**Detect the work.** Suppose a user asks `claude-opus-5-6` to set up a project folder and install a library. A response with `stop_reason: "tool_use"` tells the application to look through the content for `tool_use` blocks named `bash`. Each command sits in `input.command`, whether it is a short listing like `ls *.py` or an installation step.

**Run batches in sequence.** A single response may contain several such blocks, for example with these inputs:

```text
{"command": "mkdir -p demo && cd demo"}
{"command": "pip install requests"}
{"command": "pwd > location.txt"}
```

Execute them top to bottom in one session, then place all three `tool_result` blocks in one `user` message.

**Rely on persistence.** The third command writes its file inside `demo` because the first command's directory change is still in force. One bash process serves every call, so the working directory, environment variables and created files carry over to whatever runs next.

**Handle a reset.** If a later call has the input `{"restart": true}`, kill the shell, start another, and answer with a `tool_result` that confirms the restart. The fresh session has none of the earlier working directory, environment variables or running processes, so later commands no longer inherit the change into `demo`.